The policy-diff skill of Anthropic's regulatory-legal plugin (claude-for-legal repository) sets three rules for Claude when matter workspaces, which give each matter its own folder, are enabled. Claude loads the active matter's `matter.md` for matter-specific context and overrides. It writes outputs to that matter's folder:

```
~/.claude/plugins/config/claude-for-legal/regulatory-legal/matters/<matter-slug>/
```

And it never reads the files of another matter unless the `Cross-matter context` setting is `on`.